**Textbook passage: when a string is enough and when blocks are needed**

A Claude API Messages request written with the TypeScript SDK can express some fields either as a plain string or as an array of content blocks, which are objects with a `type`. Prompt caching and vision show when each form is used.

Consider `system` first. Prompt caching has an automatic mode, which is the recommended one, and a manual mode for fine-grained control. Automatic mode takes one top-level `cache_control` field and caches the request's last cacheable block. No block has to be marked, so `system` stays a string:

```typescript
await client.messages.create({
  model: "claude-opus-5-6",
  max_tokens: 16000,
  cache_control: { type: "ephemeral" },
  system: "You are an expert on this large document...",
  messages: [{ role: "user", content: "Summarize the key points" }],
});
```

Manual mode attaches `cache_control` to individual blocks. The system prompt is then written as an array: `system: [{ type: "text", text: "...", cache_control: { type: "ephemeral" } }]`.

The `content` of a user message follows a similar split. A text question fits in a string, as above. A turn that combines a picture with an instruction is an array. This request asks Claude Opus 5.6 to describe an image hosted at a web address:

```typescript
await client.messages.create({
  model: "claude-opus-5-6",
  max_tokens: 16000,
  messages: [
    {
      role: "user",
      content: [
        {
          type: "image",
          source: { type: "url", url: "https://example.com/image.png" },
        },
        { type: "text", text: "Describe this image" },
      ],
    },
  ],
});
```

Both examples go through `client.messages.create`.